**Q: Does the Archil EDGAR demo in claude-quickstarts need a special control plane to launch its sandboxes?**

No. In that anthropics/claude-quickstarts demo the control plane is a normal self-hosted environment, which acts as a work queue. A host process runs `ant beta:worker poll` to claim sessions. Once per claimed session, the script `on-work.py` does the following:

1. It creates an Archil sandbox.
2. It mounts the disk at `/mnt/edgar` in shared mode with `archil mount --shared`.
3. It runs `archil checkout reports/<session>` to take the session's own report directory.
4. It runs `ant beta:worker run` until the session idles.
5. It checks the directory back in, unmounts the disk and deletes the sandbox.

Each claimed session therefore gets its own short-lived sandbox.